Enterprise Frontier Safeguards (EFS, in beta) carries no charge from Anthropic, but using it on Claude Platform on AWS still has costs. Your cloud provider bills you for storage, reads, writes and key operations, plus any applicable network transfer. Anthropic accesses your bucket for reading and writing from its own regions, and this can affect what you pay for network transfer.